Every night, a bookkeeping startup's invoice job defines its assistant from scratch and then runs it. After a month, the account holds dozens of identical definitions that nobody uses, and each run waits for a new one to be created.

In Claude Managed Agents, the definition is called an agent (the saved model, system prompt and tools), and each run is a session. `agents.create()` is a one-time setup step. Calling it at the top of the hot path accumulates orphaned agents and pays the create latency for nothing.

The fix is to move `agents.create()` into a setup script, or behind an `if agent_id is None:` guard in Python, and to persist the returned `agent_id` in a config file, environment variable or secrets manager. The nightly job then loads that ID and calls only `sessions.create()`.